An IT lead at a game studio is filing an access request so that an engineer can connect a terminal coding assistant to the studio's Azure account. He wants to ask for everything once and skip anything unnecessary.

For Claude Code with Microsoft Foundry, two items are required. The engineer needs an Azure subscription with access to Microsoft Foundry. She also needs RBAC (role-based access control) permissions to create Microsoft Foundry resources and deployments, because setup begins with making a resource and deploying Claude models in it.

The Azure CLI is optional. It is needed, installed and configured, only when there is no other mechanism for getting credentials. If the engineer copies an API key from the portal, she has such a mechanism. If she plans to sign in locally with `az login`, the Azure CLI belongs on the request.